**Before I build a whole VM harness, I'd love a copy-paste Python snippet just to see what Claude sends back for a desktop task. Got one?**

This call uses Anthropic's Python SDK with the computer use toolset and needs no beta header:

```python
import anthropic

client = anthropic.Anthropic()

response = client.messages.create(
    model="claude-opus-5-6",
    max_tokens=1024,
    tools=[{"type": "computer_toolset_20260801"}],
    messages=[{"role": "user", "content": "Save a picture of a cat to my desktop."}],
)
print(response)
```

When `claude-opus-5-6` chooses to act on the desktop, the printed response has a `stop_reason` of `tool_use` and one or more `tool_use` blocks marked `"toolset_name": "computer"`. Nothing gets clicked at this point. Computer use is a client toolset, so your application has to run each call in an environment you control, send back the results and call the API again.